`tool_results`, in the Claude API Python SDK pattern below, is a list with one `tool_result` per client `tool_use` block; `server_tool_use` blocks are skipped because the API runs those tools. When `stop_reason` is `tool_use` and the list is not empty, a second request sends it with the same `tools`. A `web_fetch` call that was deferred executes on that request, and its `web_fetch_tool_result` becomes the first block of `continuation.content`.

```python
tool_results = [
    {
        "type": "tool_result",
        "tool_use_id": block.id,
        # Run your tool here; this is a fixed string.
        "content": "Linux demo-host 6.8.0-52-generic x86_64 GNU/Linux",
    }
    for block in response.content
    if block.type == "tool_use"
]

if response.stop_reason == "tool_use" and tool_results:
    continuation = client.messages.create(
        model="claude-opus-5-6",
        max_tokens=4096,
        tools=tools,
        messages=[
            *messages,
            {"role": "assistant", "content": response.content},
            {"role": "user", "content": tool_results},
        ],
    )
```